Anthropic's single-agent-loop-kit, when folding a subagent into the main agent, sorts the subagent's prompt line by line into five destinations. Procedure and domain knowledge go to the skill body. Hard limits such as policy checks, approval rules and "never do X unless Y" go into the tool, which enforces them. Facts and reference material go to a reference file inside the skill, or to a lookup tool if large or often changing. Persona, tone and greetings are deleted, since the main system prompt owns the voice. Instructions written for an older model (shouting, "think step by step", reminders to use tools) are deleted too.